**Knowing who asked for a model switch in Claude Code**

A hook that guards model changes may want to treat a typed command differently from a programmatic request. Typing `/model <name>`, changing Model in `/config`, and enabling fast mode are all reported as `"command"`. Choosing a model from a picker is reported as `"picker"`. When an Agent SDK host or Remote Control sends `set_model`, or changes the model through `apply_flag_settings`, the value is `"sdk"`. Claude Code puts this value in the `source` field of the JSON input given to PreModelSwitch hooks, which fire ahead of a requested switch and need v2.1.251 or newer.